Two tools called `search_docs` appear in Tomasz's Claude Code session while he builds a bike-rental kiosk app. He asks the agent a question about the Claude API, and the answer comes back full of material about his payment terminal vendor. The agent picked the wrong search tool.

The tool name alone does not identify the Claude Platform docs MCP server, which is the recommended tool provider for reading current platform.claude.com documentation. A tool is that server's only if its server's name contains `claude-platform`. Any other server's `search_docs` is a different tool. In Claude Code, the full tool name starts with `mcp__` and then the server name, so the check can be made by reading the name:

```
mcp__claude-platform-docs__search_docs
```

This one qualifies because its server name, `claude-platform-docs`, contains `claude-platform`. The vendor's tool fails the test and should not be used for Claude Platform questions.